Pattern 60, "Easiest-interpretation trap", is a check from verifier_patterns.md in the math-olympiad plugin of anthropics/claude-plugins-official. It is applied before solving begins. The instruction is to write down 2–3 readings of the problem statement and flag whichever one makes the problem trivial. The file's reason is that olympiad problems often plant an easy misreading, and a solution may address that reading in place of the intended one.